**Limiting developers' choice of usage-report Project in Claude Code**

An administrator who doesn't want developers switching the claude.ai Project for usage reports can close off two paths, the developers' settings files and the `--settings` flag. The limit is partial, because exporting `CLAUDE_CODE_ATTRIBUTION_PROJECT` ahead of launching Claude Code still selects a different Project. To apply the restriction, put the Project's UUID or ID in the `attributionProject` key of the organization's managed settings, on Claude Code v2.1.305 or newer.